**I read that Apollo's sales reps booked 35% more meetings with Claude-written messages. Is that number right?**

Yes, that is the reported figure. Anthropic's customer story about Apollo, the sales engagement platform, lists a 35% boost in meeting bookings with Claude-powered messaging. Tyler Phillips, AI Product Lead at Apollo, put the result as a multiple: "Sales reps using Claude power-up messaging book 1.35x more meetings than reps using traditional email methods." The comparison is between reps who used the Claude-powered messaging and reps who used traditional email methods. Apollo's AI-driven outbound messages were generated by Claude 3.5 Haiku.